`RegisterKey`, `GetKey`, `ListKeys`, `UpdateKey`, and `DisableKey` are IAM actions on Claude Platform on AWS that manage an organization's customer-managed encryption key (CMEK) registrations. A registration records that a given AWS KMS key ARN is registered. None of the five creates, changes, or disables a key in AWS KMS itself. Despite its name, `DisableKey` removes a registration, and the request is rejected as long as any workspace uses that key.